Inside the event loop of a language-learning site's release helper, the slow `deploy` function is called directly. Until it returns, the loop reads nothing and sends nothing.

When an agent in Claude Managed Agents (beta, header `managed-agents-2026-04-01`) calls a custom tool, the session stream emits an `agent.custom_tool_use` event with `name`, `id` and `input`. A client for async tools, which are turned on at session creation, starts the work in the background so it can send another message and keep reading. In Python, where `deploy` runs the tool and sends its result, and `send_message` sends a `user.message`:

```python
for event in stream:
    match event.type:
        case "agent.custom_tool_use" if event.name == "deploy":
            threading.Thread(target=deploy, args=(event.id, event.input)).start()
            send_message("While that runs, draft the release note.")
```

This loop doesn't check each call's permission outcome, so it suits only tools on `always_allow`, the default for a custom tool created through the API.